An engineer about to run a huge dataset through Claude asynchronously can begin by testing a single request shape on the Messages API, which helps avoid validation errors later. Next comes the question of size: several batches may be more manageable than one. After submission, the engineer watches processing status at regular intervals and has retry logic ready for any failed requests. These steps are the recommended practices for the Message Batches API.